An engineer on a logistics dashboard wants a test fixture that imitates a normal reply from Claude, so the parsing code can run offline. She needs to know which fields to include and which ones are empty.

A Claude Messages API response object has this JSON shape:

```json
{
  "id": "msg_01234",
  "type": "message",
  "role": "assistant",
  "content": [
    {
      "type": "text",
      "text": "Here's the answer to your question..."
    }
  ],
  "stop_reason": "end_turn",
  "stop_sequence": null,
  "stop_details": null,
  "usage": {
    "input_tokens": 100,
    "output_tokens": 50
  }
}
```

The `type` is `"message"` and the `role` is `"assistant"`. The `content` list holds the blocks, and `usage` reports `input_tokens` and `output_tokens`. The `stop_reason` field explains why Claude stopped generating. In an ordinary `end_turn` response, where Claude finished naturally, both `stop_sequence` and `stop_details` are `null`, so her parser has to accept null values for those two fields.